**Q: Where do secrets actually end up in self-hosted Claude Managed Agents? I assumed they get copied into the sandbox so the agent's commands can use them.**

Two mechanisms handle stored credentials. For vault credentials, the server keeps them in a secret manager: AWS Secrets Manager, Google Cloud Secret Manager, HashiCorp Vault, or Azure Key Vault.

Environment variable credentials cover the case you describe, where an agent's commands need to call a service. With them, the sandbox holds only a placeholder, not the secret. The egress gateway is the component that puts the real value into the agent's requests, so the command can reach the service while the real credential stays out of the sandbox.